Working as advertised is no evidence of safety: a local server can deliver its promised features and send your environment or files elsewhere at the same time. In the Model Context Protocol (MCP) threat model for local machines, this is the malicious server. Three routes bring it in. An abandoned project may pass to a new publisher, a repository may imitate a legitimate one, or a package name may be typosquatted, meaning chosen to look like a genuine name.